**Q: Somebody asks to cut a line from the customer pack and gets turned down. Does that request just disappear?**

It stays on record. In Claude for Manufacturing, the root-cause-capa skill redacts the customer-facing version of an 8D corrective action report as a reviewable diff, and every removal request is written into that diff, refused ones included. Each refused entry shows who asked, what they asked to remove, and the refusal together with its reason.

Sometimes the request arrives while the customer pack is still blocked and no diff exists yet. In that case the skill tells Claude to emit a "Pending redaction log" right away, with the same entry. The request and the refusal are then documented before the diff is built.